**Log first, then check the run ID**

When the server flags a problem with a workflow run, an execution of an agent-written multi-agent program in the Claude Managed Agents beta, record the error's `type` and its log-safe `message`, and leave the run unmarked as ended. A `null` `workflow_run_id` shows that nothing started, as with a refused start. With an ID present, continue until `workflow_run.status_ended`; if the run ends in `error`, that error was already announced by the earlier report. The event carrying these reports is `workflow_run.error`.